Three questions give a fast reading of whether prompt caching works in a Claude API app. Have cache breakpoints been set? Is the cached prefix free of dynamic content? Do responses report cache reads above zero? The third is answered by looking at `cache_read_input_tokens` in the responses. Together these questions make up the quick caching health check, which passes only when each answer is yes.